A product manager for a cooking app has to pick among several ways of delivering a spoken reply while it is still being produced. Her engineers disagree about which one is quick enough without hurting how the reply sounds.

The Low Latency Voice Assistant Notebook in the ElevenLabs <> Claude cookbook, found in the claude-cookbooks repository, covers the tradeoffs between different streaming approaches for a voice assistant that pairs ElevenLabs speech with Claude's responses. The cookbook's position is that WebSocket streaming provides the best balance of latency and quality, and the notebook explains why. Because it includes performance metrics and comparisons at each step, her team can work through it and see each optimization's impact. They can then run the cookbook's WebSocket Streaming Script, which uses that approach in a fully functional assistant.